**HTTP 503 and tags on remote sessions**

HTTP 503 is the status that the Claude Compliance API's remote session endpoints (Claude Enterprise only) send when they fail to read the tags of a session. Remote sessions include Cowork sessions in the cloud, and tags are user-set values such as a cost code. The failure is not limited to the affected entry: one session with unreadable tags fails the entire request. The correct handling is to retry the request with backoff.